A developer who writes an Agent Skill for Claude Platform on a Windows machine should still type `reference/guide.md` and `scripts/helper.py` when referring to bundled files. Forward slashes function on every platform, Windows included. The alternative spelling, such as `scripts\helper.py`, triggers errors on Unix systems. For that reason, Windows-style paths count as an anti-pattern in Skill authoring, meaning a practice to avoid in all cases.